# Local and cloud session visibility in Claude Code

Local sessions in Claude Code are stored on your machine, per project directory, and teammates can't open them unless you share them. `/export`, which writes the whole conversation to a file, is the way to share one. Your company may still be able to review your sessions. Cloud sessions follow different rules: those set to Team visibility, or started from Slack, can be visible to other members of your organization.